**Two quick Go SDK naming questions for the Anthropic Admin API: what are the param structs called, and which method returns my organization's info?**

Parameter types follow the pattern `anthropic.BetaOrganizationUserListParams`, which is the type for listing members. Its `Limit` field takes a wrapped value, `anthropic.Int(10)`:

```go
params := anthropic.BetaOrganizationUserListParams{Limit: anthropic.Int(10)}
```

Organization info, the `GET /v1/organizations/me` endpoint, is fetched in Go with `client.Beta.Organization.Get(ctx)`. Watch for this when translating examples between languages, because the Python SDK names the same operation `client.beta.organization.retrieve()`. Go says `Get` and takes the context, while Python says `retrieve`. The Admin API, which manages the organization itself, appears in SDK releases from August 26, 2026 on.